`docker compose up --build -d`, run from `hosting/docker`, starts the hybrid (Tier 1b) server of the Claude Cookbook recipe "Hosting your agent". This is the long-lived FastAPI process that lets a Python Claude Agent SDK research agent accept follow-up messages. A request to the health endpoint on port 8000 confirms that it is up; `GET /health` returns 200 with `{"status": "ok"}`.

```bash
cd hosting/docker && docker compose up --build -d
sleep 3
curl -s http://localhost:8000/health
```

The server performs no authentication and trusts its callers.